Clarifying the goal is the signature move for both Claude Code and Claude Cowork in Anthropic's AI Fluency Index. A signature move is the gateway behavior that most reliably lifts other fluency indicators, and here it means stating clearly what you want before Claude starts working. Users who clarify the goal also specify format more often, set interaction style more deliberately and break down tasks more effectively. A curriculum for either product that fails to establish goal clarity will produce users who hand off vague requests and then wonder why the output missed the mark.